**Q: I'm new to SEO tooling. What ground does the Search Console Skills plugin from Automations.app cover, and how big is it?**

Its listing in the Claude marketplace describes it as "12 advanced Search Console SEO operations skills." The description names nine subject areas: content decay, search demand, CTR (click-through rate) experiments, competing URLs, localization, brand strategy, migrations, structured data and decision logs. Individual skills have names that begin with `sc-`. Two examples are `sc-content-decay-portfolio`, which deals with content that used to be strong, and `sc-localization-rollout`, which deals with investment in multilingual SEO.